Mateo asked Claude Science in Claude to download a public dataset from a university archive, and the code couldn't reach the site. He started downloading files by hand and uploading them one at a time.

Code running in the cloud, which is the default for Claude Science, can reach only the sites that his plugins and settings allow. To add the archive on his Pro plan, he goes to Settings > Capabilities and adds the site. Then he waits a few minutes and starts a new chat, rather than retrying in the old one. On Team and Enterprise the route differs: members ask their admin to add the site, then likewise wait a few minutes and start a new chat.